**Latency dropped in my before/after run. Is that enough to call it a win?**

*I tuned adaptive thinking on the Claude API, replayed identical requests both ways, and the new version is quicker. That's the only thing I recorded.*

Replaying the same requests with and without the change is the right setup, but latency is one of four things to compare. Adaptive thinking lets Claude choose per request whether and how long to reason, so record all of these:

1. Answer quality
2. Latency
3. Output tokens
4. How often Claude thinks

Quality deserves attention in your case, because asking for less thinking can lower it on tasks that need the reasoning. For the token side, each response's `usage` includes `output_tokens`, along with `thinking_tokens` inside `output_tokens_details`. Collect the three missing measures before you ship.